etoro's internal agents, more than 20 of them built on Claude Code, work across architecture, IT operations, DevOps, banking, finance, and marketing. Each agent has its own identity, memory, and sealed environment. Anthropic's case study says that separation is what lets a regulated company trust them. In CEO Yoni Assia's words, "The neo-banking agent and the marketing agent can't touch each other's world, by architecture, not by promise."